Some tool outputs are missing from the activity log that Fatima built for a museum's cataloguing team. Her filter matches a single event name, and she suspects that is too narrow.

In the beta Bedrock API, described in the Claude Platform docs, the result of a built-in tool call can arrive as either a `user.tool_result` event or an `agent.tool_result` event, so client code should handle both. The rule applies to listing and streaming, for sessions and for session threads:

```
GET /anthropic/v1/sessions/{session_id}/events
GET /anthropic/v1/sessions/{session_id}/events/stream
GET /anthropic/v1/sessions/{session_id}/threads/{thread_id}/events
GET /anthropic/v1/sessions/{session_id}/threads/{thread_id}/stream
```

Fatima widens her filter to accept `user.tool_result` as well as `agent.tool_result` wherever she reads from these four endpoints.